**I just want to ask Claude Code a side question about something we discussed earlier in this chat. Do I need to spin up a subagent for that?**

No, use the `/btw` command. For a question about something that is already in your Claude Code conversation, `/btw` is the better choice than a subagent, which is a separate assistant running in its own context window.

Two properties of `/btw` are worth knowing before you use it. It has no tool access, so it isn't the way to get something that requires a tool call. Its answer also isn't added to the conversation history.